A senior engineer who maintains a large codebase worries that an automated helper will rewrite files before anyone has agreed on the approach. JetBrains' coding agent, Junie, addresses this with a four-step workflow that balances the agent's autonomy with developer control, according to Anthropic's customer case study.

1. Task assignment: the developer delegates a coding task, which can range from a simple change to a complex feature.
2. Project exploration: Junie analyzes the codebase to understand the project's context.
3. Solution proposal: Junie presents a plan for developer review before making changes.
4. Task execution and testing: Junie implements the code, tests it, and adjusts it if needed.

The third step answers the engineer's concern, because she reviews the plan before Junie changes the code.